After trying several providers' packages, a kiosk manufacturer concludes that none can operate the particular browser setup in its test lab. An engineer finds sample code from Anthropic on GitHub and proposes shipping it as is.

Writing a driver, the code that operates the browser for the SDK browser toolset (beta, Python and TypeScript), is an advanced case. It is meant for exactly this situation, where no provider's driver fits, and it can be done with a browser automation library such as Playwright.

The sample the engineer found is the example browser driver in the `browser-toolset` folder of the anthropics/claude-quickstarts repository. It comes in Python and TypeScript and controls Chromium through the Chrome DevTools Protocol (CDP). It isn't production code, though, so the team can study it while building its own driver but should not deploy it unchanged.